**Q: I'm new to this. My Wi-Fi drops a lot, so I figured a remote SSH session in Claude Desktop on 3P always dies when I lose the connection. True?**

Not necessarily. In an SSH remote session in Claude Desktop on third-party (3P), version 1.40609.0 or later, the Claude Code engine runs on the remote host, and it can keep running while Claude Desktop is disconnected. Three kinds of options cover disconnects and time limits: keeping a long turn running, alerting the user, and limiting how long engines run with no connection. Permission prompts work differently from the rest of the engine's work. They appear in Claude Desktop on your device, and the engine waits on the host until you answer.